**Six kinds of reply to a personal data request**

Six different letters can answer a person's request about their personal data. One acknowledges receipt and another asks for identity verification. A third fulfills the request for access, deletion or correction. Two are denials, partial and full, and each comes with an explanation. The last gives notice of an extension. Anthropic's Legal Productivity Plugin uses these six as the sub-categories of data subject request (DSR) responses in its `/legal-response` skill.